**Q: My understanding is that the onboarding command in Anthropic's HR Plugin gives you more than a checklist, including something for pairing the new person with a buddy. Is that right?**

Yes. When you run `/onboarding` in Anthropic's HR Plugin, you supply the new hire's name, role, team and start date. From those four details it generates an onboarding checklist, a first-week calendar, a tool access list and a buddy assignment template.

```
/onboarding
```

The command works without integrations if you describe your process. Connecting an HRIS and a knowledge base lets it draw on them for templates. The plugin lives in the `human-resources` folder of Anthropic's knowledge-work-plugins repository.